One customer of a fleet-fuel reporting tool runs on Microsoft Foundry, another on Amazon Bedrock. The developer got Claude Opus 4.7 working on Bedrock first, then pasted the same `anthropic.`-prefixed name into the Foundry settings. That prefix belongs to Bedrock alone.

The model ID is the string that selects the model, and Claude Opus 4.7 has three of them across seven platforms:

| Model ID | Platform |
| :---- | :---- |
| `claude-opus-4-7` | Claude API, Claude Platform on AWS, Microsoft Foundry, Claude Models on Google Cloud (Google managed), Claude Models on Google Cloud (Anthropic managed) |
| `anthropic.claude-opus-4-7` | Amazon Bedrock |
| `global.anthropic.claude-opus-4-7` | Amazon Bedrock (bedrock-runtime) |

For the Foundry customer, the correct value is the bare `claude-opus-4-7`. Claude Platform on AWS also takes that unprefixed form, even though it is an AWS offering.